A full-text search over exported Claude Code conversations at a payments startup misses an error string that an engineer remembers seeing near the end of a very long build log. The prompts and replies are indexed; the tail of the log is absent.

The cause is truncation in the Compliance API (Claude Enterprise). Local and remote session transcripts contain user prompts and assistant responses, but by default every tool input, and every text entry in a tool result, is cut at 10,000 bytes. The cap can be raised on request to about 1 MiB, and the indexer should ask for that.

OpenTelemetry logging offers less here by default. It carries prompts and responses as its content-capture settings allow, reduces tool inputs to truncated summaries, and reports tool results as metadata such as size and success. Claude Code can additionally capture result content through an optional, size-capped setting.